A merger leaves an HVAC-quoting software company with a new brand, and a developer is told to relabel or remove anything in Claude Platform that predates it. One entry resists every attempt.

This is the default workspace, which every organization has. It is permanent: it cannot be renamed, archived, or deleted. The API gives no way around the naming rule either. Update Workspace accepts the default workspace's `wrkspc_` ID but rejects a new name for it.

To get a workspace under the new brand, the company creates an additional one and assigns members, service accounts, Developer API keys, and resource limits there. Leaving the default workspace in place costs no slot, because it doesn't count toward the organization's default maximum of 1,000 workspaces.